Attaching a customer-managed encryption key (CMEK) can turn on Access Transparency, Anthropic's record of human access to covered content by its personnel. On Claude Platform, Claude Platform on AWS, or Claude Models on Google Cloud (Anthropic managed), it turns on only for the workspace that receives the key. On Claude Enterprise it turns on for the whole organization, yet content in claude.ai stays uncovered. The first matching case applies, and one case ranks ahead of both: an organization that offers Enterprise Frontier Safeguards to its customers and carries their traffic.